**Q: We're moving Claude Tag sessions to a self-hosted environment. Private IP ranges are still blocked there like on the hosted side, right?**

No, this is a point where the two differ. A self-hosted Agent Proxy, the network layer that session requests pass through on their way to other hosts, connects to private address ranges. In an Anthropic-hosted environment, private and internal network addresses remain blocked, even under an allow-all `*` domain entry.

The self-hosted Agent Proxy still refuses two kinds of destination: link-local addresses and known cloud metadata addresses. Session requests to those are rejected. When you plan the move, don't count on the self-hosted proxy to reject a request just because its destination is a private address.